**Inviting a user to an organization by email with Anthropic's API**

To ask a person to join an organization through Anthropic's beta organization API, a client sends a `POST` request to `/v1/organizations/invites`. The invitation is made by email. This operation is called Create Invite, and it is one of four operations among the Invites endpoints, alongside List Invites, Get Invite and Delete Invite.

```
POST /v1/organizations/invites
```